**Restricting which hosts an agent can reach**

A git host and a package registry might be the only hosts that a build-fixing agent is permitted to reach, in an example given by Anthropic. A team can list the allowed hosts for an environment, and a request to a host off that list gets blocked. Where the team runs the sandbox for the agent's code itself, its own firewall is the place to set those limits. Limiting network access this way is one of four security principles of Claude Managed Agents.